"Read one dead job honestly" is the fourth of the first checks in the fictional runner-infra triage example in Anthropic's oncall-kit. It means opening the full log of one CI job that died, not the summary. The reason given is that OOM (out-of-memory) and disk-full failures masquerade as test failures and as "runner flakiness" equally well.